Two configuration choices close off local tampering with memory files: turn off the agent's `bash` tool, and supply no custom tool or MCP server that writes to the sandbox's filesystem. They matter because an altered file stays altered. Subsequent tool calls see the modified content while the worker serves the session, unless the store receives a new version of that file in the meantime and the next sync replaces the local one. This lack of automatic restoration applies to `read_only` memory stores in self-hosted Claude Managed Agents sandboxes (beta).